Price per user is fixed so low on a consumer app that reorganizes photo libraries that its many small steps must run on a cheap model. Results wander, and the developer considers having a strong Claude model supervise each step.

This is one of the documented cases where a multi-model topology, a team of models, deserves a preflight check in an eval-driven cost-reduction search: the executor, the model that carries out the work, is constrained to be cheap or non-Claude. The arrangement that can pay is narrow. The strong model is called once, up front, to write a plan, and the executor then runs with zero mid-run interaction. Step-by-step supervision falls outside it.

"Can pay" is not a guarantee. The developer measures the plan-then-execute pair on the app's own eval, since teams of models are usually not worth adopting.